How many tokens did a season of episodes take to translate? A developer at a subtitle-translation service asks this of her Claude API trace data, and notices the same token figures on a parent row and again on rows beneath it.

In OpenTelemetry tracing for the Claude API, one request's tokens can appear on several spans (the steps of a trace). She counts each token once by summing `gen_ai.usage.input_tokens` and `gen_ai.usage.output_tokens` on these spans only:

- API spans: `anthropic.model_request`, `anthropic.compaction` and `anthropic.session.outcome_evaluation`.
- SDK spans: `anthropic.messages.create` with the kind `CLIENT`, only for requests that have no API spans.

A request with API spans is therefore counted from those spans, and its client span is skipped. When a client span is counted and the API compacted that request's context, she also adds `anthropic.usage.compaction.input_tokens` and `anthropic.usage.compaction.output_tokens`.